**Q: I'm new to the Compliance API. I can see that people share sessions, but how do I follow a share from the time it's made to the time it's pulled back?**

Three activity types in the Compliance API feed (`GET /v1/compliance/activities`) cover session shares. `session_share_created` is recorded when a share is created, `session_share_accessed` when a share is accessed, and `session_share_revoked` when a share is revoked. All three define a `share_id` string, which is the field to match on when you line up activities for the same share. Write your code defensively, because `share_id` is optional and nullable on each of the three: it can be missing or `null`. Keep `session_share_revoked` apart from `session_revoked`, a different activity that records a user revoking a session itself.